Five steps take a prior authorization case from a finished assessment to a closing summary in Anthropic's Prior Authorization Review Skill for Claude Code. The assessment is loaded first, and its recommendation is then confirmed or overridden. Content specific to the decision comes third, followed by the decision waypoint file that records the outcome, and the run ends with a final summary on display. This sequence is the execution flow of Subskill 2, named Decision & Notification.